**Memory stores in self-hosted sandboxes**

Memory stores can be attached to Claude Managed Agents sessions that run in a self-hosted sandbox, according to the Claude changelog entry dated August 19, 2026. Anthropic's wording is that sessions in a self-hosted sandbox "can attach memory stores too." The news appeared in the same entry that introduced allowed and blocked domains for an agent's web search and web fetch tools.